**Direct and SCIM groups compared in `anthropic_beta_rbac_group`**

RBAC (role-based access control) Groups in an Anthropic organization can come into being in two ways. The `anthropic_beta_rbac_group` data source of the Anthropic Terraform provider reports which one applies through `source_type`, a read-only String with exactly two available values.

| `source_type` value | How the group was created |
|---|---|
| `"direct"` | Created directly, for example in the organization's admin settings |
| `"scim"` | Provisioned by the identity provider |

The admin settings are given as one example of direct creation, while `"scim"` always points to the identity provider as the origin.

The value of `source_type` is one of six read-only attributes in the schema. The other five are `created_at`, `id`, `name`, `role_ids` and `updated_at`. Where `source_type` says how a group was created, `created_at` says when, as a String holding an RFC 3339 timestamp. Its counterpart `updated_at` uses the same type and format for the moment the group was last updated.

The admin settings matter for a second attribute as well. The `role_ids` attribute, a List of String, gives the RBAC Role IDs attached to the group. Attaching roles is handled in the admin settings, and this API only allows the attachments to be read.